**Pricing a Claude API prompt in advance**

The multiplier `0.000004` is the dollar price of one input token on `claude-opus-5-6`: $4 divided by one million. A 50,000-token prompt on that model therefore has an estimated input cost of $0.20. Other models need their own per-token input price in place of this number. The token count itself comes from the Python SDK method `client.messages.count_tokens()`:

```python
count_response = client.messages.count_tokens(
    model="claude-opus-5-6", messages=messages, system=system
)
dollars = count_response.input_tokens * 0.000004
```